When a service is already connected and one Slack channel needs its own credential, an admin can create one that no channel uses until it is assigned. Assignment happens under **Assign access**, by choosing the new credential in the channel's row, with **Add place** bringing in a channel that's missing from the list. In Claude Tag, the starting point is the page of a connector found on the **Claude's connectors** tab: open the **⋮** menu at the top and select **Add credential**.